**The `cwd` option and skill loading in the Claude Agent SDK**

The `cwd` option sets the directory where the Claude Agent SDK starts looking for project skills. The SDK loads `.claude/skills/` from that directory and from every parent directory up to the repository root. If skills are not found, make sure `cwd` points at or below the directory containing `.claude/skills/`, within the same repository.

```python
options = ClaudeAgentOptions(
    cwd="/path/to/project",  # .claude/skills/ here or in a parent directory
    setting_sources=["user", "project"],
    skills="all",
)
```